# Thread summaries in Claude for Outlook

Thread summarization in Claude for Outlook reads a whole conversation, every reply and forward included, and reports three things: what has been decided, what is still open, and who owes what. Each claim carries a citation to the specific email it came from, and selecting that citation opens the message in Outlook. A prompt such as "What's been decided and what's still open?" starts it. The add-in is generally available on Pro, Max, Team, and Enterprise plans and through third-party platforms; the Free plan does not include it.